`web_fetch` and `web_search` are the two web tools in the Claude Managed Agents toolset `agent_toolset_20260401`. Each should be given `enabled: true` only if the job, as it is described, needs the web. A general-purpose or open-ended job does not meet that condition, so both tools stay off for it. The TypeScript tool entry below disables them.

```typescript
{
  type: "agent_toolset_20260401",
  default_config: { enabled: true, permission_policy: { type: "auto" } },
  configs: [
    { name: "web_fetch", enabled: false },
    { name: "web_search", enabled: false },
  ],
}
```